**Speeding up Claude when thinking can't be turned off**

On Claude Opus 5.5, sending `{"type": "disabled"}` as the `thinking` value returns a 400 error, so removing thinking is not a route to faster or cheaper responses. A separate Claude API control does that job. While `thinking` concerns only whether thinking blocks are used, this one sets the work spent on the full response, and lowering it shrinks thinking along with everything else. It is effort, found at `output_config.effort`.